The stdio transport is what most local Model Context Protocol (MCP) servers use. The client spawns the server as a subprocess, and the two exchange messages over stdin and stdout. Client and server share one trust domain and run side by side with the same privileges. By design, neither the protocol nor the MCP SDKs defend one against the other, and the SDKs assume full trust between stdio peers. The stdio transport is therefore not a sandbox.